**Cowork and its data sources**

Cowork is a workspace in Claude that works with the tools a person already uses. It reaches services such as Slack and Notion through connectors, the links between Claude and those tools, and it reads from browser tabs through Claude in Chrome. Once messaging, task and dashboard sources have been added, Cowork queries them in parallel.